A project coordinator at a game studio keeps her team's work in Jira and wants to know whether Claude could read a ticket, change it and leave a note on it. She checks the tool list on the Natoma plugin's page in the Claude marketplace. Among the tools that Natoma lists are five for Atlassian and Jira:

```
atlassianUserInfo
getJiraIssue
editJiraIssue
lookupJiraAccountId
addCommentToJiraIssue
```

Going by the names, getJiraIssue, editJiraIssue and addCommentToJiraIssue match her three needs, while lookupJiraAccountId and atlassianUserInfo deal with accounts and users. Natoma's listing describes the plugin as connecting Claude to internal tools and enterprise apps so that it can take actions, and these Jira tools are part of that set. She adds Natoma with the "Add to Claude" link.